Saving a dollar per million input tokens and five dollars per million output tokens against Claude Opus 5's $5 / $25 comes with four code changes. Control thinking through effort alone, which defaults to `medium`, since disabling it is no longer possible. Remove forced `tool_choice`, which fails with a 400. Treat thinking blocks as bound to their model and conversation. Move computer use to `computer_toolset_20260801`. The tokenizer, feature set, 1M context and 128K output carry over to the $4 / $20 model (cache reads $0.20), Claude Opus 5.5.